At an online tutoring service, an on-call rotation sorts incoming alerts and a smaller group investigates them. Everyone currently shares one role with access to the whole bucket where Anthropic sends investigation requests.

That bucket is the Case bucket of Enterprise Frontier Safeguards (beta), and each request to investigate messages is a Safety Case. Anthropic recommends splitting access by prefix so that people who triage alerts don't see prompts and responses. On Amazon S3 the four prefixes are:

| Prefix | Contents | Access |
| --- | --- | --- |
| `review-cases/` | One file per Safety Case | Triage and reviewers read |
| `review-notices/` | One file per Safety Notice (a message from Anthropic) written as a file | Triage and reviewers read |
| `transcripts/flagged/` | A Transcript of each message in a Safety Case | Reviewers read |
| `review-responses/` | Your response file per Safety Case | Reviewers write |

The on-call role therefore needs only the first two prefixes.